The Coinversa Pulse listing in the Claude marketplace gives sample questions for its Hyperliquid data. They include "Are the best traders long or short Bitcoin right now?", "Where are the big liquidation clusters on ETH?" and "What are top traders and whales doing on the S&P 500?". Two more are "Is gold crowded? Is open interest building into this move?" and "Who are the most profitable traders this month?".